**Q: What happened to Claude Cowork?**

Anthropic's Claude for Financial Advisors page says that "Claude Cowork is now just Claude," so users no longer have to choose where to get work done. The change has not reached every plan at once. Anthropic says the update is rolling out to Pro and Max plans, with more plans to follow. Users on a different plan will be walked through the update in the product, according to the same page.